**The folder chip and "in this folder"**

The folder chip in Claude Cowork's chat bar shows which folder a prompt is working with, for example Brand / System-Source. Paired with the words "in this folder," as in "Turn the brand docs in this folder into a shared skill called /on-brand," it points Claude at your own documents. Together they tell Claude that your guidelines are the authority, not what it knows about branding in general.